Four platforms accept either beta header for Claude's mid-conversation tool changes, which add or remove available tools between turns: Microsoft Foundry, Claude Platform on AWS, the Claude API and Claude Models on Google Cloud (Anthropic managed). On these, a request should send `inline-tools-2026-09-15`. Two further platforms, Amazon Bedrock and Claude Models on Google Cloud (Google managed), are listed for one header only, so requests there enable the beta with `mid-conversation-tool-changes-2026-07-01`.